**I'm developing a Claude Code plugin in a marketplace folder on my laptop. I assume I need to bump the version after every edit so the changes get picked up?**

You don't. A relative-path plugin in a marketplace that you added from a local path is loaded in place, meaning Claude Code reads it straight from its folder inside the marketplace and doesn't copy it into the plugin cache. At every session start it loads whatever source files are there now, regardless of what the version string says. Running `/reload-plugins` in an open session also applies your edits. Version bumps matter for plugins that Claude Code copies into its cache, because there the computed version decides whether the cached copy gets replaced.